Suppose an application opens a fresh Claude Managed Agents (beta) session for every task on the same GitHub codebase. Each session needs the repo cloned into its container before work begins, yet later sessions get going more quickly. The speedup comes from repository caching, which applies to repos attached through the `github_repository` session resource and helps any future session that uses the same repository.